A freelancer paying for her own API usage worries that a growing plugin test suite will one day run up a large bill, so she watches the terminal, ready to stop it by hand.

`claude plugin eval` in Claude Code (v2.1.269 or later) has no cost ceiling by default, and `--max-cost-usd <usd>` adds one:

```bash
claude plugin eval . --max-cost-usd 20
```

The ceiling applies to the run's list-price cost estimate, not to plan usage. It is checked before each run starts. Once the amount is spent nothing further begins, but runs already under way finish, so total spend can go over the ceiling by the cost of those runs. If any run is left unstarted, the command exits with code 2 and reports partial results.